**Checking which brands receive an account's purchases**

Brands can receive the purchases from a retail account that is linked through Subtotal. A shopper who wants to know which brands those are can check with Claude, which can show the shopper's linked accounts and, account by account, the brands receiving purchases. Claude gains this ability from a marketplace plugin that connects it to the shopper's own purchase history, Subtotal: For Shoppers.